**Policy review: granting rate limit requests on Claude Platform on AWS**

A teammate proposed an IAM statement so that an administrator could use **Request higher limits** in the Claude Console. It allowed `List*` and `Create*` wildcards on this resource:

```text
arn:aws:aws-external-anthropic:us-west-2:123456789012:workspace/wrkspc_01AbCdEf23GhIj
```

**Finding.** The statement does not grant what the form needs. The two relevant actions are scoped to the account, and wildcards on a workspace ARN don't reach them:

```text
aws-external-anthropic:ListAccountRateLimitIncreaseRequests
aws-external-anthropic:CreateAccountRateLimitIncreaseRequest
```

**Fix.** Allow both actions in a statement with `"Resource": "*"`, or attach the `AnthropicFullAccess` managed policy, which grants the pair. Don't assume that another AWS managed policy covers them. Open its policy document and look for a `"Resource": "*"` statement that allows each action.

**After the fix.** The administrator signs in with the Admin role, visits `platform.claude.com/spending/rate-limits`, clicks **Request higher limits**, completes every field, and clicks **Send request**. The reply comes from Anthropic support to the contact email entered in the form. The organization is limited to one request per 24 hours.

**Reviewer's caveat.** IAM changes help only if the organization is eligible for the form. Organizations with HIPAA readiness enabled, a Zero Data Retention (ZDR) arrangement, or customer-managed encryption keys (CMEK) turned on still see **Contact sales** or get an error on send, even holding both actions. They must give the same information to their Anthropic account representative or Anthropic support. That route is open to every other organization as well, so it can serve the team while the policy change waits for approval.